**About 500 words as the floor for an agent prompt**

Roughly 500 words is the least an agent's system prompt should run, and that space should describe the role, state 3 core responsibilities, lay out a process of 5 steps and define the format of the output. The plugin-dev plugin, Anthropic's toolkit for developing Claude Code plugins, sets this floor in the length guidelines of `system-prompt-design.md`, where the tier is called the Minimum Viable Agent.